Fatima's retail company uses Claude Platform on AWS. She has to retire a seasonal support agent built on Claude Managed Agents, and the snippet a friend sent her points at `api.anthropic.com`, which is not the host her setup uses.

On Claude Platform on AWS, the beta Archive Agent call is a POST to `https://aws-external-anthropic.$AWS_REGION.api.aws/v1/agents/$AGENT_ID/archive`, with the AWS region in the hostname. The example request sends `anthropic-version: 2026-10-21`, `anthropic-beta: managed-agents-2026-04-01` and the workspace as the header `anthropic-workspace-id`:

```bash
curl https://aws-external-anthropic.$AWS_REGION.api.aws/v1/agents/$AGENT_ID/archive \
    -X POST \
    -H 'anthropic-version: 2026-10-21' \
    -H 'anthropic-beta: managed-agents-2026-04-01' \
    --aws-sigv4 "aws:amz:$AWS_REGION:aws-external-anthropic" \
    --user "$AWS_ACCESS_KEY_ID:$AWS_SECRET_ACCESS_KEY" \
    -H "x-amz-security-token: $AWS_SESSION_TOKEN" \
    -H "anthropic-workspace-id: $ANTHROPIC_AWS_WORKSPACE_ID"
```

Fatima fills in her region, agent ID, AWS credentials and workspace ID.